**Tool calls from workflow runs showing up on my session stream**

*After enabling async tools on a Claude Managed Agents session, I'm seeing waiting calls on the stream that came from a workflow run and from a subagent. I thought the setting was only for the main conversation. Bug?*

That's intended. One `async_tools` setting, chosen when the session is created, applies to the primary thread, to subagents and to the threads of workflow runs. When any of those threads has a call waiting, it reaches the session stream as it comes, so your client should expect calls from all of them.

Two kinds of thread fall outside the setting. An advisor's thread isn't covered, and neither is the thread of an outcome evaluation, even in a session created with `{"type": "enabled"}`.